# Checklist for reading one item from `anthropic_federation_rules`

The `anthropic_federation_rules` data source belongs to the Anthropic Terraform provider, currently in public beta. Each entry in its `items` list is a federation rule, which mints access tokens for verified JWTs (JSON Web Tokens) that meet its conditions. These five checks show how much a rule allows.

- [ ] **Identity.** Look at `target`, which says what the rule targets, and check its `type` before reading the other fields. For the type `service_account`, minted tokens act as that service account. Inside `target.service_account`, the tagged ID is in `service_account_id`, while `service_account_name` is the display name at read time and is ignored on writes.
- [ ] **Permissions.** Read `oauth_scope`. It lists the OAuth scopes granted on the minted token, separated by spaces.
- [ ] **Reach.** See whether `applies_to_all_workspaces` is true. If so, the rule is enabled for every workspace in the organization, including those created after the rule, and `workspace_ids` is ignored at exchange time even if it contains IDs.
- [ ] **Duration.** Note `token_lifetime_seconds`, and remember that minted tokens are capped at `max(60, min(this value, 2 × remaining assertion validity))` seconds. An assertion with little validity left can therefore produce a cap lower than the configured number.
- [ ] **Audience.** Inspect `match.audience`. A value there is matched exactly against the JWT's `aud` claim, or against any element when `aud` is an array, and it overrides the default. With no value, the default holds: `aud` must equal Anthropic's expected audience for the issuer.